Letting an agent carry on during its tool calls takes two things in Claude Managed Agents: a beta header and a setting supplied at session creation. The header is `managed-agents-2026-04-01`, needed because the feature is in beta (on select models). The setting applies to a single session, the one you are creating. Its name is `async_tools`, and the value that turns the async tools feature on is `{"type": "enabled"}`.